**We have a couple of households with the same surname. I assume the estate-and-tax-brief skill stops and asks which one I mean instead of guessing?**

That's what its instructions require. In Anthropic's Claude for Financial Advisors plugin, the estate-and-tax-brief skill has one required input, the household name, and it tells Claude to ask for that first if it's missing. Its disambiguation rule, shared with every other skill in the plugin, then tells Claude to confirm the household before pulling anything. When more than one household matches the name, Claude is to show the candidates and ask which one you mean before proceeding. The rule ends with a flat instruction: "Never proceed on a name match alone."